Dmitri Sim connected a hosted MCP server by its URL without giving it a label. Now he tries putting `@` in front of the URL to send it a command, and that form isn't accepted.

`mcpdo`, the experimental client in `@modelcontextprotocol/inspector`, has two ways to pick a connection on a command: `@name`, or `--connection <name>`, shortened to `--conn`. The `@name` form only allows letters, digits, `_`, `.` and `-`, and a URL contains characters outside that set. An unlabeled URL connection is named after the URL, so `--conn <url>` is the only way to reach it:

```bash
mcpdo --conn https://example.com/mcp tools/list
```

For an ordinary name, both forms work the same:

```bash
mcpdo @my-server tools/list
mcpdo --conn my-server tools/list
```